Engineers at a ticket-resale marketplace already watch their services in a general monitoring tool. Their new listing-description feature calls the Messages API, and that call shows up as a blank gap in the timeline. One of them proposes a custom timer around it.

OpenTelemetry tracing for the Claude API fills the gap. Datadog (AI-powered observability and security), Dynatrace, New Relic and Honeycomb are all partner observability platforms that receive Claude traces. A trace is the full record of one request, and spans are its steps. Each Claude request can appear inside the application's own traces, linked to the user or feature that sent it.

For the SDK's view, the team installs the Anthropic SDK and registers a tracer provider, which needs no permission. For the API's view, including each model run, an Admin adds a destination in the Claude Console or with the Admin API.